**"Approve again" vs. "link again" in Linked billing**

*Aren't these the same thing? Before re-approval I was going to unlink the customer and make them a new profile.*

Don't do either of those. Claude Platform's Linked billing beta, which lets customers pay for Claude usage through their own Claude organization, uses the two terms for different procedures.

**Approve again** means that you send the customer through the same approval they went through when they first linked. You use their existing user profile, and you leave them linked beforehand.

**Link again** means following the guide titled "Link a customer again", which covers each case. When a recovery step names one of these terms, do that one. Adding a refresh token, for example, calls for approving again.